**Zoom Cobrowse SDK: questions about config values and errors**

The answers below come from the Cobrowse SDK API reference in the partner-built Zoom plugin, part of Anthropic's knowledge-work-plugins repository. "Config" means the object passed in `new ZoomCobrowse(config)`, and `cobrowse` is the resulting instance.

*Where does the SDK Key go?*
It goes in the config option `sdkKey`, which is a string.

*Is the JWT token the same option?*
No. The JWT token has its own option, `token`, which is also a string.

*Which setting enables annotations?*
Annotations are controlled by `features.annotations`. Its type is boolean.

*How is masking specified?*
The option is `masking.selectors`. It takes an array, and each entry is a CSS selector to mask. It is the only array among the six documented config options.

*Can an application supply its own PIN?*
Yes, through two options. The boolean `byop.enabled` is described as "Use custom PINs", and the string `byop.pin` is described as "Custom PIN value".

*How does an application learn about an error?*
It subscribes to the `error` event, and the callback is handed an error object:

```javascript
cobrowse.on('error', (error) => {
  // error.code - Error code
  // error.message - Error description
});
```

*What separates the two error fields?*
`error.code` carries the error's code, while `error.message` carries its description. The reference names these two fields and gives no list of possible code values.